**Am I right that `present_disclosure` isn't always available in the commerce-agents shopping agent?**

Yes, that is correct. In the anthropics/commerce-agents repo, `present_disclosure` is one of the shopping agent's built-in presentation components (tools the model calls to render a card on the frontend), but it is registered only with `enable_disclosures`. Without that setting the tool is not registered. Its content is filled from `StorefrontBackend.get_disclosure`, so the disclosure comes from the storefront backend. That matches the repo's general contract for components, in which the server joins the facts that a card displays. The component is defined with the other shopping components in `shopping_agent/enrichment.py`.